WebFetch in Claude Code has a hostname check, and there is a way to skip it when Anthropic cannot be reached. The setting for this is `skipWebFetchPreflight`. You are free to choose where it lives, because all four kinds of settings file accept it: your user settings, the project's settings, local settings, and managed settings deployed by your organization.